**A backstop for a mistyped role pattern**

An analytics company generates weekly reports with the Claude API from ECS tasks that authenticate with AWS-signed tokens. Several engineers edit the access settings, and the lead worries that a careless change to the role pattern would go unnoticed.

A Workload Identity Federation rule can check more than its `subject_prefix`, the field matched against the token's subject. For AWS, the rule can also pin the account ID. The token has a claim named `https://sts.amazonaws.com/`, and that claim contains an `aws_account` field. A CEL `condition` in the rule can match this field against the company's account ID.

The condition serves as a second check in case the prefix is misconfigured. The lead keeps `subject_prefix` set to the full role ARN, `arn:aws:iam::<account>:role/<role-name>` without a trailing `*`, and adds the `aws_account` condition alongside it.